Paying for the top effort level on Claude Fable 5.2 or Claude Mythos 5.2 often buys little: `max` costs more and runs slower than `xhigh`, so it belongs to ceiling measurements and the rare job indifferent to time and tokens. `xhigh` is justified by a measured gain on the hardest long-running coding and agentic work, and `low` or `medium` by evals showing steady quality. Because adaptive thinking is always on, effort is the main control, and the recommended starting point is the default, `high`, where most capability gain has already arrived.